**Dynamic workflows in Claude Code**

Dynamic workflows are used in Claude Code, Anthropic's agentic coding tool, to orchestrate many subagents at once. The Claude Code team uses them for this purpose and explains how in a blog post titled "A harness for every task", published at https://claude.com/blog/a-harness-for-every-task-dynamic-workflows-in-claude-code. The post is suggested reading for people who have installed Claude Code and want to go deeper.